Evan Magnussen, Garner Health's platform engineering manager, described Claude Code permission management before auto mode as a tedious cycle of hand-curating approved command lists and watching piped commands get rejected. As of Anthropic's August 7, 2026 article, he and most of his colleagues use auto mode, in which a classifier evaluates each action, in every session. "We've built out a standardized software development lifecycle for the entire engineering organization that is really only possible because of auto mode," he said.